**What must happen before a late MCP specification fix merges**

Nothing merges into a frozen Model Context Protocol (MCP) specification in its final month until it is both approved and validated. Validation means that affected implementation maintainers have reviewed the fix and that relevant regression and conformance checks have run, with conformance coverage revised if observable protocol behavior differs. The process also leaves a record of the vote, decision, validation results, and changed implementation guidance, notifies affected SDK maintainers, and refreshes the release notes and readiness summary. These are the hard-freeze correction requirements of SEP-3398, accepted 2026-10-14.